**Our admin is about to accept the terms for EFS. Do we have to sign something separate for Enterprise Data Controls?**

On Claude Platform, one acceptance is enough. The EFS and Enterprise Data Controls terms grant both offerings together.

The two serve different storage setups. Enterprise Frontier Safeguards (EFS), which is in beta, is Zero Data Retention for eligible organizations using Claude's most capable models, and it requires your own bucket. Enterprise Data Controls lets you use a customer-managed key or switch off Anthropic Human Review on Anthropic-managed storage.

An Organization Admin accepts the terms from the Programs page in the Claude Console, after Anthropic confirms that the organization is eligible. Accepting the terms gives EFS access only to organizations that don't process protected health information (PHI).